**Keeping namesakes separate during clustering**

Two extracted entities can both be called "Armstrong" while one walked on the Moon first and the other was a jazz trumpeter. Merging them would be wrong, and the name alone gives no way to know that. The Claude Cookbook knowledge graph guide addresses this by showing `claude-sonnet-5-5` a short sentence about each entity when asking it to cluster names into real-world entities. Those sentences are the one-line descriptions produced earlier at extraction time, and they serve as the disambiguation context for Claude-driven entity resolution.